Haphazard selection is one of the sample selection approaches described by the audit-support skill in the finance plugin of Anthropic's knowledge-work-plugins repository, a skill that supports SOX 404 testing of internal controls over financial reporting. The skill reserves it for cases where random selection is impractical because there is no sequential listing of the population, and where the population is relatively homogeneous. Its advantages are that it is simple and requires no technology. Its drawbacks are that it is not statistically valid and is susceptible to unconscious bias.